Tomás, the sole sysadmin at a small agency, assumed that allowing four simultaneous jobs on one worker would give each job a quarter of the machine. Then one developer's heavy test run slowed everyone else's Claude Code work.

The setting he used is `--capacity` on the runner of a Claude Code self-hosted environment, a public beta on Team and Enterprise plans that runs cloud sessions on an organization's own infrastructure. The flag caps how many sessions the runner runs at once, and it does not divide CPU or memory among them. Every session on that runner draws from the same container CPU and memory, so no session has a reserved slice.

If Tomás also wants to keep one session's memory use from ending the others, he should run one session per runner at `--capacity 1`, each under its own memory limit.